**If previews aren't stored, is this zero data retention?**

*I read that event deltas in Claude Managed Agents are never persisted. Does that make a session that uses them eligible for ZDR?*

No. It's true that `event_start` and `event_delta`, the live preview events of this beta feature, exist only on the stream. Eligibility for zero data retention (ZDR) is a separate matter: Managed Agents, event deltas included, is not eligible. The one exception is self-hosted Managed Agents under Legacy ZDR. Sessions are stateful resources, and a session's transcript persists until you delete it. So turning on previews leaves the retention status unchanged, and removing a transcript is an action you have to take yourself.